**Reference: the tools in the Stewdio plugin**

The Stewdio plugin in the Claude marketplace lets a person describe a motion graphic, brand asset or animation to Claude and then refine what comes back in Stewdio's visual editor. Its listing names 18 tools that the plugin makes available. Sorted by the object in each name, fourteen of them fall into four families.

| Family | Tools | Count |
|---|---|---|
| Assets | `create_assets`, `list_assets`, `rename_asset`, `delete_asset` | 4 |
| Files | `create_file`, `list_files`, `rename_file`, `delete_file` | 4 |
| XML | `read_xml`, `write_xml`, `edit_xml` | 3 |
| Comments | `create_comment`, `list_comment_threads`, `resolve_comment_thread` | 3 |

The asset and file families mirror each other, since both have a create, a list, a rename and a delete tool. One detail of spelling differs between them: the asset creation tool is plural (`create_assets`), while the file creation tool is singular (`create_file`). The XML family uses other verbs, namely read, write and edit. In the comment family, one name refers to a single comment (`create_comment`) and two refer to threads (`list_comment_threads` and `resolve_comment_thread`).

Four tools sit outside these families: `capture`, `open_stewdio`, `read_documentation` and `send_feedback`. Adding them to the fourteen in the table gives the full set of 18 tools that Stewdio offers in Claude.